A build engineer is setting up a Windows .NET video app and has a pile of Zoom SDK files to place: headers, libraries to link and files needed when the program runs. The guide "SDK Wrappers and GUI Integration," part of the Zoom plugin in Anthropic's knowledge-work-plugins repository, shows where they go in its `videosdk-windows-dotnet-quickstart` layout.

The Zoom SDK files sit under `sdk/x64/`, in three folders. `h/` holds the C++ headers, `lib/` holds the static libraries (`.lib`), and `bin/` holds the runtime DLLs (`.dll`). Other parts of the guide rely on the `bin/` path. Its WPF example initializes the wrapper with `_sdk.Initialize(@".\sdk\x64\bin")`, and its post-build event copies the DLLs into the output directory:

```batch
xcopy /Y "$(SolutionDir)sdk\x64\bin\*.dll" "$(OutDir)"
```

Following the same folder names lets him use both lines unchanged.